**Eight tools that accept their own override on a Bedrock agent**

Eight tools of the agent toolset can be configured one by one when the Anthropic Terraform provider manages a Managed Agents agent on Amazon Bedrock. They are `read`, `write`, `edit`, `glob`, `grep`, `bash`, `web_fetch` and `web_search`. A separate optional block carries the name of each tool. Those blocks are the attributes of entries in `tools.agent_toolset_20260401.configs`, the list of per-tool overrides on the `anthropic_beta_bedrock_agent` resource.

```terraform
tools = [{
  agent_toolset_20260401 = {
    configs = [{ grep = { enabled = true } }]
  }
}]
```